Keeping short model names pointed at chosen versions

Priya leads a backend team whose developers type short names like `opus` and `sonnet` when they switch models in Claude Code. She keeps a wiki page of long model IDs for them to paste instead, and nobody reads it.

Claude Code calls those short names model aliases, and four environment variables decide what each one maps to: `ANTHROPIC_DEFAULT_FABLE_MODEL` for `fable`, `ANTHROPIC_DEFAULT_OPUS_MODEL` for `opus`, `ANTHROPIC_DEFAULT_SONNET_MODEL` for `sonnet`, and `ANTHROPIC_DEFAULT_HAIKU_MODEL` for `haiku`. Each value has to be a full model name, or the equivalent identifier for the API provider.

```bash
export ANTHROPIC_DEFAULT_OPUS_MODEL='claude-opus-4-8'
export ANTHROPIC_DEFAULT_SONNET_MODEL='claude-sonnet-5'
```

Her developers can keep typing `opus` and get Opus 4.8. These variables define the aliases; if Priya also wants to choose the model that sessions start on, she sets a separate variable, `ANTHROPIC_DEFAULT_MODEL`.